Checking code before it is committed or merged is a job that can start in two ways: the user indicates they are ready to commit, so validation runs first and any issues are surfaced, or the user simply asks for the code to be validated. Those cases are named "Pre-commit validation" and "Explicit validation request", and they belong to the validation agent template in plugin-dev's agent triggering guide (`triggering-examples.md`). That template's frontmatter summarizes both triggers:

```yaml
description: Use this agent when you need to validate code before commit or merge. Typical triggers include the user signaling readiness to commit, and an explicit validation request. See "When to invoke" in the agent body.
```